**The advisor tool and long-horizon agents**

Long-horizon agentic work is what the advisor tool (Claude Platform, beta) is suited to: coding agents, computer use and multistep research pipelines. In such workloads most turns are mechanical, yet an excellent plan is crucial. The tool lets a lower-cost executor model handle those turns and consult a higher-intelligence advisor model for strategy. Quality lands close to what the advisor would reach alone, while the bulk of tokens are generated at the executor's rates. One limit applies: as the executor's own capability approaches the advisor's, the benefit shrinks.